For months, a public library has had Claude operate its old cataloguing program on screen, clicking and typing in new arrivals through Amazon Bedrock. The day the developer switched the model to Claude Opus 5.6, the requests were rejected, even though the tool definition still said `computer_20251124` as before.

The feature is computer use, a client-implemented tool that is generally available on the first-party Claude API, Claude Platform on AWS, Bedrock, Google Cloud Vertex AI and Microsoft Foundry. Its generally available form is `computer_toolset_20260801`, which needs no beta header. The earlier `computer_20251124` and older versions are beta on all five platforms.

Claude Opus 5.6 and Claude Sonnet 5.6 reject those earlier tools, and Bedrock is no exception. The library's developer should replace `computer_20251124` with `computer_toolset_20260801` and drop the computer use beta header.